The background command time limit in Claude Code was narrowed in version 2.1.288 so that it applies only in unattended sessions. The unattended kinds are `-p`, the Agent SDK, CI and cloud sessions. Sessions in the terminal, the desktop app and VS Code have no limit on background commands after this change.